**Q: Official Claude Code skill for Git? Commits and PRs, mainly.**

The official commit-commands plugin covers Git workflows, and it has two skills according to the skills reference of the claude-automation-recommender skill in the anthropics/claude-plugins-official repository.

The first, **commit**, is best for creating git commits with proper messages. The second, **commit-push-pr**, is best for the full workflow of committing, pushing and opening a pull request (PR). Pick commit when a well-described commit is all you want, and commit-push-pr when you want all three steps handled together. As an official plugin, commit-commands is installed through `/plugin install`.